Two researchers share the same `~/.bashrc` template on their lab computers, including this line:

```bash
export DATASET_DIR=/data/survey
```

When Claude runs the analysis script in Claude Desktop's Code tab, one researcher's run finds the folder and the other's says the variable isn't set, even after she starts a new session and reopens the app.

The Claude Code version is worth checking here. Before v2.1.304, Claude Code doesn't pass variables exported in the shell profile to the commands it runs. Whenever an exported variable is missing in a Desktop session on macOS or Linux, check which Claude Code version that session runs.

She also has a route that doesn't rely on `export`: add `DATASET_DIR` to a saved local environment, an entry in the environment selector, and start a new session from that environment.